**Rotating a tunnel's CA without downtime**

Two active CA certificates is the limit for one tunnel in MCP Tunnels (private beta), and that second slot is what allows a CA rotation with no downtime. A CA is added by POSTing `-d "{\"ca_certificate_pem\": $(jq -Rs . < ca.crt)}"` to `/v1/tunnels/{id}/certificates`, and a GET on the same path shows what is registered. Removing trust in a certificate uses the Tunnels API's revoke endpoint:

```shell
curl -X POST "https://api.anthropic.com/v1/tunnels/${TUNNEL_ID}/certificates/${CERT_ID}/revoke" \
  -H "Authorization: Bearer $API_TOKEN" \
  -H "anthropic-version: 2023-06-01" \
  -H "anthropic-beta: mcp-tunnels-2026-02-24"
```